**`process.stdin` events in a Node.js status line script for Claude Code**

`process.stdin.on('data', ...)` and `process.stdin.on('end', ...)` are how a Node.js status line script reads the JSON that Claude Code sends it. Node.js reads stdin asynchronously, so the `data` handler appends each chunk to a string and the `end` handler calls `JSON.parse(input)`. Optional chaining (`?.`) safely handles fields that are null.

```javascript
#!/usr/bin/env node
let input = '';
process.stdin.on('data', chunk => input += chunk);
process.stdin.on('end', () => {
    const data = JSON.parse(input);
    const model = data.model.display_name;
    const pct = Math.floor(data.context_window?.used_percentage || 0);
    console.log(`[${model}] ${pct}%`);
});
```